**Before and after: revising a model comparison report for a Claude API app**

A team choosing between two configurations of its Claude API application drafted a report, then rebuilt it. The table shows what changed in each column.

| Column | First draft | Revision |
|---|---|---|
| Quality | Pass rate, alone on the summary page | Pass rate with cost and latency beside it, per variant |
| Number style | "B is faster and cheaper than A" | Absolute dollars and seconds first |
| Tokens | Estimated from character count | Input, output, cache-read and cache-write counts from each response's `usage` block |
| Cost | One assumed price per token | Recorded tokens priced for the model on that row, cache rates included |
| Latency | Timer around the whole case | Final successful request only |
| Wall-clock | Mixed into latency | Its own optional column |

The layout changed because the decision was about quality for a given cost and latency, which a pass rate rarely answers. With all three figures in view, the trade-offs no longer have to be inferred.

The cost method changed because length-based estimates can be wrong by enough to reverse which variant is cheaper, and a flat rate ignores both the row's actual model and its cache pricing.

The timer moved because the first draft measured the rig. It counted client-side retries and backoff sleeps, which penalises whichever variant met more transient errors. It also counted the wait behind the runner's semaphore (the lock that limits concurrent requests) and the post-processing after the response arrived. None of that is model time. The team still found the total elapsed time useful, so it is stored under a separate heading.